An IT administrator at an architecture firm keeps an inventory of what each connected app can produce. A partner wants to add a slide-building connector to Claude, so the administrator needs the exact names of the tools that make something new or send a deck out.

For Beautiful.ai MCP, the Claude marketplace connector for building and editing Beautiful.ai presentations, there are six creation and export tools:

- `create_presentation`
- `create_slide`
- `create_upload_url`
- `create_public_link`
- `create_password_protected_link`
- `export_presentation`

Five of them begin with `create_`. Two of those five are named for links, one public and one password protected. The sixth tool is named for export, and the listing gives PDF and PowerPoint as the export formats. She can copy these six names into her inventory as written.